`extraKnownMarketplaces` and `enabledPlugins` are the two Claude Code settings keys that register a plugin marketplace (a catalog of plugins) and name the plugins to enable from it. Placed in a repository's `.claude/settings.json`, they cover that repository's contributors and not a whole fleet. The marketplace entries take effect only in a folder the contributor has trusted, and Claude Code skips them with no message in an untrusted folder.

```json
{
  "extraKnownMarketplaces": {
    "your-marketplace": {
      "source": { "source": "github", "repo": "your-org/your-marketplace" }
    }
  },
  "enabledPlugins": {
    "code-formatter@your-marketplace": true
  }
}
```